**Q: How does an MCP Events client tell a quiet stream from a dead one? Is the heartbeat notification the permanent answer?**

That is listed as an open question in SEP-3415, the Model Context Protocol (MCP) Events Extension proposal (created 2026-10-05, status Final). Distinguishing a silent stream from a broken one is a transport concern, and `subscriptions/listen` and other long-lived requests share it, so liveness might belong in the core protocol.

If the core protocol defines a keepalive with interval negotiation, the Events extension would defer to it for liveness. `notifications/events/heartbeat` would stay, but only to advance the cursor (the client's resume position) during quiet periods, and that job needs far less frequent messages. The SEP is a historical record of the accepted design, so check the current MCP specification for authoritative requirements.